A zero on a baseline eval case can mean that the grader rejected the Claude-powered app's output, or that the harness itself broke. Only the first kind belongs in the scored denominator, so the second kind is removed before the first round of iterative improvement. Telling them apart means reading the runner's failure record, either a per-case error field or an errors sidecar, for all zero-scoring cases rather than a sample. The two labels are grader verdict and harness error.